`output_tokens_details` is a field of the `BetaUsage` object in the Claude beta Messages API that breaks output tokens down by category.

```
output_tokens: number
output_tokens_details: BetaOutputTokensDetails or null
```

It is a read-only decomposition meant for observability. One example of what it shows is how many billed output tokens were spent on internal reasoning that may have been summarized before being returned. It does not replace `output_tokens`, which remains the inclusive, authoritative total used for billing.